`wait` is the tool that Claude calls under async tools on the Claude Messages API once it has run out of things to do or say and needs a slow call's result to continue. Async tools let your application answer a slow custom tool call immediately with a `tool_result` marked `status: "running"` and deliver the outcome later. If `wait` didn't exist, Claude would be limited to rechecking the work repeatedly or finishing its turn with nothing to report. Your application answers the `wait` call, so the pause happens in your code. Claude Opus 4.8 and newer models support the feature, and it needs no beta header of its own.